One run is all that Claude Code's `--permission-prompts none` flag covers, so a later `claude -p` command that omits it doesn't inherit its effect. When calls that would wait on a permission prompt should be denied in subsequent runs as well, move the choice into configuration. In either user settings or managed settings, give the value `true` to `permissions.denyInsteadOfPrompting`.